Utilization above 90% for 2 periods is the threshold for both alarms that the Claude Code Agent's AWS deployment has by default, one for CPU and one for memory. Other conditions are left to whoever deploys it: EFS burst credits running out, the service becoming unhealthy, and tasks failing are suggested as alarms to add when needed. The defaults, named High CPU and High Memory, are CloudWatch alarms created by the CDK stack in the archived Anthropic repository riv2025-long-horizon-coding-agent-demo.